**My Agent Skill sort of works. How do I decide what to fix next?**

*I've reread my `SKILL.md` five times and it looks fine to me, but the results are uneven. What should I be looking at?*

Stop rereading and watch Claude use it. An Agent Skill is a `SKILL.md` instruction file plus optional bundled files that Claude reads as needed, and the way Claude moves through those files tells you what to change. Look for four signals:

- **Unexpected exploration paths:** files get opened in an order you didn't plan.
- **Missed connections:** references to important files aren't followed.
- **Overreliance on certain sections:** one file is read again and again.
- **Ignored content:** a bundled file is never opened.

Base each revision on what you saw Claude do in practice, and leave your assumptions about how it ought to behave out of the decision.